**Q: I've been announcing elicitation support just once per connection in my MCP client. Is that enough for the 2026-07-28 spec?**

Once is not enough. In the 2026-07-28 Model Context Protocol (MCP) specification, a client that supports elicitation, meaning server requests for user input, MUST declare the `elicitation` capability on each request. The declaration goes in `_meta.io.modelcontextprotocol/clientCapabilities`. A client that handles both form mode and URL mode sends this:

```json
{
  "_meta": {
    "io.modelcontextprotocol/clientCapabilities": {
      "elicitation": {
        "form": {},
        "url": {}
      }
    }
  }
}
```

The `form` key signals support for structured input collected through the client, and the `url` key signals support for sending users to an external URL.